Priya's usage report undercounts exports. Her script treats any two entries with the same artifact and the same destination application as duplicates and drops one, so a designer who sent one Claude artifact to the same tool three times shows up once.

The data comes from the Compliance API's `GET /v1/compliance/activities`, where `claude_artifact_sent_to_partner` records a member sending an artifact export to a partner application (a third-party application in Claude's connector directory) over a temporary link. The field she should key on is `claude_artifact_send_id`, the tagged ID of that send. A new one is issued for every link created, so two sends of the same artifact to the same partner are distinct.

Counting unique `claude_artifact_send_id` values, rather than pairs of `claude_artifact_id` and `partner_mcp_directory_server_id`, gives the designer three sends. The count reflects sends, whether or not the partner retrieved each file.